**`take_finished` and `add_results`: the pair to modify for progress updates**

`take_finished` and `add_results` are two functions of the sample Python async tool loop for the Claude Messages API. The first waits for results and collects them, but only from tool calls that finish. The second builds the message of results in `messages`. To send progress updates, which carry new output from a call that is still running, change both. Make `take_finished` react to new output and collect it. Then make `add_results` follow the rules for what comes after a response that you leave out of `messages`.